In an interactive fiction app written in Ruby, long chapters from Claude keep stopping after 20 seconds, even though words were arriving steadily right up to the cutoff. The developer had built the client this way to keep short calls snappy:

```ruby
anthropic = Anthropic::Client.new(timeout: 20)
```

That line is the cause. In the Anthropic Ruby SDK, a `timeout` that is set explicitly also ends any stream running longer than that many seconds, whether it was set on the client or in `request_options`. It limits total duration, so steady data doesn't save the stream.

One fix is to leave `timeout` off the client and pass `request_options: {timeout: 20}` only on the short calls. Silence is governed by a different setting, `stream_idle_timeout`: by default, a started stream fails after 5 minutes with no data, so stalled chapters are still caught.